**Someone told me that on AWS, Enterprise Frontier Safeguards for customers means Fable or nothing. Our product is built on Claude Sonnet 5.5, so are we stuck?**

That holds for only one of the two AWS routes. Amazon Bedrock (bedrock-runtime) lists just Claude Fable 5.2, 5.1 and 5 for Enterprise Frontier Safeguards (EFS) on customer traffic. Claude Platform on AWS lists all models as supported, in beta on the Messages API, so it's the route for a model outside the Fable family such as Sonnet 5.5.

EFS lets your eligible customers use supported models with their safety data in a bucket that you or they hold. Your company needs Anthropic's approval to offer it, and Claude Platform on AWS follows the EFS guide's "Setup on other platforms" steps.